A commercial counsel remembers a supplier contract that lapsed two years ago and wonders whether an automated lookup will surface it, and whether it can tell her whom to contact on the supplier's side. The vendor-check skill of Anthropic's Legal Productivity Plugin, in the anthropics/knowledge-work-plugins repository, covers both when the systems are connected. In a CLM (Contract Lifecycle Management system), it looks for active agreements, expired agreements from the last 3 years, agreements in negotiation or pending signature, and amendments and addenda. Her lapsed contract falls within that window. In a CRM, it looks for the account status and relationship type, associated opportunities or deals, and contact information for the vendor's legal or contracts team.